**Ending an MCP sampling tool loop**

Each LLM response in an MCP sampling tool loop might ask for more tools, so a server might set an upper limit on the number of rounds. When the last permitted round arrives, the server can force a final result. One example of doing so is to set the `mode` of `toolChoice` to `"none"` in that last `sampling/createMessage` request:

```json
"toolChoice": {"mode": "none"}
```

The cap is optional. Only clients that declared `sampling.tools` can be sent tool-enabled requests, and new implementations SHOULD NOT adopt sampling at all, since protocol version `2026-07-28` deprecated it.